One MCP session, opened at startup and held until the worker exits, carries the calls to a Model Context Protocol (MCP) server wrapped as custom tools in a Claude Managed Agents (beta) self-hosted sandbox. The server at the other end has to be the one whose tools you declared on the agent. The prebuilt component that serves those tools ships in just three SDKs, namely Python, TypeScript and Go, and it is called `EnvironmentWorker`.